Before upgrading a bowling alley's lane-fault agent from `claude-sonnet-4-6` to `claude-sonnet-5-6`, a developer checks whether its passwordless access to the repairs MCP server depends on the model.

It doesn't. That access comes from workload authorization grants, which let an agent call an MCP server under its own identity. They are in beta on every model, through the Managed Agents API on the Claude API, and your organization must request access. The required beta header is `managed-agents-2026-04-01`, shown here in a cURL call that creates a `wag` credential:

```bash
curl --fail-with-body -sS \
  https://api.anthropic.com/v1/vaults/vlt_011CZkZDLs7fYzm1hXNPeRjv/credentials \
  -H "Authorization: Bearer $(ant auth print-credentials --access-token)" \
  -H "anthropic-version: 2026-10-21" \
  -H "anthropic-beta: managed-agents-2026-04-01" \
  -H "content-type: application/json" \
  -d '{
    "display_name": "Tickets",
    "auth": {
      "type": "wag",
      "mcp_server_url": "https://mcp.example.com/mcp",
      "scope": "tickets:read"
    }
  }'
```

Substitute your own vault ID, URL and scopes. Admin API keys aren't supported.